**Q: My router rewrites the request when Claude Opus 4.7 takes a turn, because it refuses system-role messages. Can I save that rewritten version and carry on from it?**

No, treat the rewrite as a throwaway for that model. When the conversation returns to a model that accepts `role: "system"` messages, send the full stored history again, system messages included, with the original system prompt and tools.

On models with preserved thinking, such as Claude Opus 5.5, each thinking block is tied to what came before it: `system`, `tools`, and every earlier message. The prefix check tests for changes there. If you keep the merged system prompt, the altered tools, or the history with system messages removed, the request can fail that check and get a 400 error.